`anthropic.BetaManagedAgentsGitHubRepositoryResourceParams` describes a GitHub repository that a Claude Managed Agents session mounts as a resource. In the Go SDK it sets `URL` and `AuthorizationToken` as plain strings and `MountPath` through `anthropic.String`. A pointer to it is placed in the `OfGitHubRepository` variant of an entry in the session's `Resources`.

```go
session, err := client.Beta.Sessions.New(ctx, anthropic.BetaSessionNewParams{
    Agent:         anthropic.BetaSessionNewParamsAgentUnion{OfString: anthropic.String(agent.ID)},
    EnvironmentID: environment.ID,
    Resources: []anthropic.BetaSessionNewParamsResourceUnion{{
        OfGitHubRepository: &anthropic.BetaManagedAgentsGitHubRepositoryResourceParams{
            URL:                "https://github.com/org/repo",
            MountPath:          anthropic.String("/workspace/repo"),
            AuthorizationToken: "ghp_your_github_token",
        },
    }},
})
```

The agent referenced by `agent.ID` must already exist.